On-call engineer Benedikt starts each shift facing a long list of production errors with no sense of which ones hurt users most. He wants a ranked report produced on a schedule.

The `sentry/` quickstart in Anthropic's claude-quickstarts repository runs a Sentry triage agent on Claude Managed Agents with no host process. A deployment starts a session on a cron expression. The agent pulls the last 24 hours of issues through Sentry's hosted MCP (Model Context Protocol) server, asks Seer for root-cause analysis where it is available, and writes a user-impact-ranked report.

Setup runs inside Claude Code with Sentry's Agent Plugin, which Benedikt uses to pick the org and project. A browser OAuth grant lands in a vault as a refreshable `mcp_oauth` credential. Anthropic injects it on the MCP connection and refreshes it, and the sandbox never holds a token.